One engineer maintains a JavaScript front end, a Python service and a Rust tool. He wonders which test commands a stop-blocking rule would accept as evidence that tests were run. The example rule `require-tests-run` in the hookify plugin, from Anthropic's claude-plugins-official repository, answers with exactly one condition:

```yaml
conditions:
  - field: transcript
    operator: not_contains
    pattern: npm test|pytest|cargo test
```

A condition names what to inspect, how to compare it and what to compare it with. Here `field: transcript` points at the transcript, `operator: not_contains` checks for absence, and the pattern lists `npm test`, `pytest` and `cargo test` separated by `|`. The rule is meant to trigger when none of those three commands appears in the transcript. The example is disabled as shipped, with `enabled: false`, so he would have to enable it first.